A studio manager at a video production company is preparing for a review of a long-running client job. She asks Claude for a summary of the money side and is tempted to paste the result into her slides under the heading "Did we make a profit?"

The listing for the Harvest plugin for Claude gives a warning that applies here. Financial summaries from the plugin are based on the invoice line items returned by Harvest, meaning the individual entries on invoices. According to the listing, those summaries "are not an authoritative statement of project profitability." The manager can present the summary as a view of what appears on the invoices, but she should not label it as the final word on whether the job was profitable.